`client.beta.environments.list` and `client.beta.environments.retrieve` are the Ruby SDK methods for looking up Claude Managed Agents environments, the objects that sessions reference through `environment_id`. The `list` method is called here with no arguments and returns the environments. The `retrieve` method takes a single environment's ID as a positional argument and returns that specific environment.

```ruby
# List environments
environments = client.beta.environments.list

# Retrieve a specific environment
env = client.beta.environments.retrieve(environment.id)
```